`platform_federation_rule_created` is a compliance activity type in the Claude API's `GET /v1/compliance/activities` feed. It records the creation of an OIDC federation rule. Such a rule allows tokens from a federation issuer, meaning a registered external identity provider, to authenticate as a service account, a user or an OAuth app. A rule may additionally match on token claims or on a condition expression, but this event doesn't include those matchers.